**Supplying the Box secret on Macs running Claude Desktop**

A Mac running Claude Desktop on third-party inference provides Box's OAuth client secret through two lines of shell that print it as JSON:

```bash
#!/bin/sh
printf '{"clientSecret":"%s"}' "YOUR_BOX_CLIENT_SECRET"
```

Hard-coding the value this way exposes it to every person able to read the file, so reading it from a secret store or vault CLI is the approach to take when the Macs have one. The file has to be executable, and `/opt/corp/bin/box-mcp-secret` is an example location. It serves as the client secret helper script for Box.